Wen maintains an open-source library and dislikes one habit of Claude Code: it sometimes sends a copy of the whole conversation off to work in the background. She has been typing "please don't branch this chat" at the start of each session, and she wants a lasting fix that changes as little else as possible.

Those copies are forks, subagents that inherit the full conversation history, and fork mode lets Claude start them on its own. A deny rule stops them without turning the mode off. Wen adds this entry to `permissions.deny` in her settings:

```text
"Agent(fork)"
```

The rule stops forks only, so fork mode stays on along with its other effect: in interactive terminal, VS Code, or desktop sessions on her machine, Claude still can't wait for a subagent other than `web-fetch`. Turning the mode off requires setting `CLAUDE_CODE_FORK_SUBAGENT` to `0`.